The finance lead at a startup that makes a tutoring app on the Claude API has a worry. The app plans to have customers pay Anthropic for their own usage, and she asks whether the startup gets stuck with the charge when a customer can't be billed.

It doesn't. Under linked billing, the beta feature that lets a product bill a customer's usage to that customer's Claude Platform organization, the product chooses on each request who pays. If a customer-paid request can't be billed to that customer, Anthropic refuses the request instead of billing the product.

So a request marked as customer-paid doesn't fall back onto the startup's bill. The consequence shows up in the app: the request is refused, and the startup's engineers need to expect that outcome for customer-paid requests.